A weather-station project needs an agent that opens sensor logs and runs a few shell scripts. The developer has been switching off every unwanted built-in tool one by one and worries about missing one.

The prebuilt toolset in Claude Managed Agents, `agent_toolset_20260401`, enables all eight of its tools when listed bare. To enable only specific ones, turn the default off in `default_config` and opt in per tool in `configs`:

```json
{
  "tools": [
    {
      "type": "agent_toolset_20260401",
      "default_config": { "enabled": false, "permission_policy": { "type": "auto" } },
      "configs": [
        { "name": "bash", "enabled": true },
        { "name": "read", "enabled": true }
      ]
    }
  ]
}
```

Only `bash` and `read` are enabled here. The `write`, `edit`, `glob`, `grep`, `web_fetch` and `web_search` tools stay off with no entry of their own. The same `default_config` sets the `auto` permission policy, so the server evaluates each call to the two enabled tools.